**`max_iterations` on the tool runner**

`max_iterations` is an optional number parameter of `toolRunner()`, the beta method in the Anthropic TypeScript SDK that returns a `BetaToolRunner`. It sets the maximum number of tool execution iterations. The default is no limit, so a runner created without it has no cap on iterations. The example allows up to 10, with `searchDocsTool` as a previously defined tool.

```ts
const runner = anthropic.beta.messages.toolRunner({
  model: 'claude-sonnet-5-6',
  max_tokens: 1000,
  messages: [{ role: 'user', content: 'Find every page that mentions rate limits.' }],
  tools: [searchDocsTool],
  max_iterations: 10,
});
```